**Proof from the member's side**

A car-wash chain uses a Claude Enterprise MCP tunnel so that site managers can ask Claude about supply orders. After a settings change, the developer's habit is to announce success and wait to see whether a manager reports trouble.

A direct check is part of applying the change: once it is deployed, test the tunnel with a tool call. Here, that could mean asking Claude something that uses the supply-order tool.

The test follows the deployment's own checks. On Kubernetes, no old pod should remain and each new pod should be Ready (connected to Anthropic). On Docker Compose, the proxy's log should show `mcp-proxy listening`, and the tunnel client's log should show `relay authenticated` with no `at capacity` line.

One exception applies: this closing test isn't called for when the deployment was a step within another procedure.